A logistics company runs its parcel-routing service on an on-premise kubeadm cluster. Each pod already mounts a short-lived token signed by the cluster, and the developer wants the Claude API client to authenticate with it.

Workload Identity Federation (WIF) exchanges that projected service account token for an Anthropic access token. The pod spec supplies five environment variables: the path of the mounted token file, plus the IDs of the federation rule, organization, Anthropic service account and workspace.

```yaml
env:
  - name: ANTHROPIC_IDENTITY_TOKEN_FILE
    value: /var/run/secrets/anthropic.com/token
  - name: ANTHROPIC_FEDERATION_RULE_ID
    value: fdrl_...
  - name: ANTHROPIC_ORGANIZATION_ID
    value: 00000000-0000-0000-0000-000000000000
  - name: ANTHROPIC_SERVICE_ACCOUNT_ID
    value: svac_...
  - name: ANTHROPIC_WORKSPACE_ID
    value: wrkspc_...
```

Here the token volume is mounted at `/var/run/secrets/anthropic.com` and the projection's `path` is `token`, which together give the file path. `ANTHROPIC_WORKSPACE_ID` is required when the rule covers multiple workspaces.